So that finance teams can verify what it produces, Claude cites where its information came from, according to Anthropic. That information can come from a firm's internal data, which the firm can connect itself, or from ready-made connections to providers including Snowflake, Databricks, Box, Daloopa, Dun & Bradstreet, Moody's, PitchBook, Morningstar, S&P Global (Capital IQ), FactSet, and LSEG. These pre-built connections are part of Claude for Financial Services.